Governance in the requirements and design play of Claude Academy's AI-native SDLC playbook rests on applying live policy during drafting. The organization's skills, its policies in skill form, act as constraints while Claude writes the spec, instead of policy conflicts being found in a review weeks later. Version control logs three things: the spec, the prompt that produced it and the skill versions in force. The product owner signs off on the spec and routes flagged concerns to the named policy owners.